**Q: Claude apps gateway is Bedrock-only, isn't it?**

It supports considerably more than Bedrock. An upstream, the provider that Claude apps gateway forwards Claude Code inference to, can be any of these six:

- Amazon Bedrock
- Claude Platform on AWS
- Claude Models on Google Cloud (Anthropic managed)
- Google Cloud's Agent Platform
- Microsoft Foundry
- The Anthropic API

You pick among them in the `upstreams` block of the gateway's configuration. Clients send Anthropic Messages API requests to the gateway regardless of which you choose, and the gateway translates for each upstream and can fail over between them.